Callum builds custom cabinets and wants to know what he really makes on each kitchen. He suspects his workers cost him more than their hourly pay but has never worked out how much. "Just add whatever is typical," he tells Claude.

The figure he is missing is a burden rate, the loading applied on top of raw wages in job costing. The payroll-prep skill in Anthropic's small-business plugin says in its Books Sync reference: "Do not invent a burden rate." Its reason is that "A made-up 22% loading makes every job margin wrong in the same invisible direction." The 22% is only an example of an invented number, not a suggested rate.

Under the skill, Claude allocates Callum's raw wages by the job hours on the timesheets and labels them as raw wages. Fully burdened cost is used only when the owner has given a burden rate.